When a search for a client's name turns up several matches, Claude for Financial Advisors has Claude present the candidates and ask the advisor to pick one before going further. A matching name alone is never treated as enough to proceed, and the household is confirmed before any data is pulled. This is the disambiguation rule in the `portfolio-rebalance-review` skill, and it applies equally across all the other skills in Anthropic's plugin.